**Cloud compute in the Expo connector**

The Expo connector, per its Claude marketplace listing, supplies an agent with on-demand cloud compute. The listing names two uses for that compute. One is testing, for which the agent gets iOS simulators and Android emulators. The other is producing release builds, for which it gets build machines. The listing's wording is "Give your agent on-demand cloud compute."